A sales enablement trainer teaches new hires a checklist for judging whether a deal is real: who holds the budget, what hurts, how the decision gets made. She can't listen to every call to see whether they follow it, and she worries that software would invent answers the prospect never gave.

Attention's platform, which uses Claude as its reasoning engine, evaluates sales calls against strict qualification frameworks such as MEDDIC. The letters stand for Metrics, Economic Buyer, Decision Criteria, Decision Process, Identify Pain and Champion. Anthropic's case study on Attention sets out two requirements for this evaluation. The platform has to work without hallucinating details, meaning it must not make up things that weren't said, and it must not produce advice too generic to act on. The case study notes that transcription is easy, while reliable, nuanced sales intelligence is not.